**One hour left on the clock**

Suppose a request paused and its response completed 23 hours before the developer reads the Claude Message Batch results. About one hour remains to continue that turn, so the follow-up batch should be created immediately. It doesn't matter if the hour runs out while that batch is still processing, because the check that counts is at creation. The item with this 24-hour lifetime, which starts when its own response completes, is the Resumable Messages (beta) resumption token.